The TypeScript type for a Model Context Protocol (MCP) tool's `inputSchema`, which describes the tool's arguments, is defined by SEP-2106 (created 2026-01-06, Final) as follows:

```typescript
inputSchema: {
  $schema?: string;
  type: "object";
  [key: string]: unknown;
};
```

It replaces this earlier definition:

```typescript
inputSchema: {
  type: "object";
  properties?: { [key: string]: object };
  required?: string[];
};
```

The new form keeps `type: "object"`, adds an optional `$schema` string, and admits any further key. Since SEP-2106 is a historical record, the current MCP specification and changelog are the authoritative reference.